Two tickets reached a help desk on the same day. In one office, behind a gateway that rejected unfamiliar request content, Claude tab work carried on normally. In another, turns failed outright and the gateway logged `401`. Both groups used **Manual** mode.

One behavior of Claude Desktop 19.28495.1 or later explains both. On an LLM gateway, a Claude tab session in **Manual** mode asks the model provider to review shell commands. If the gateway or provider refuses that request, the session usually sends it again without asking for the review, and commands then run with no review. That is the first office. After some errors, such as `401`, the turn fails instead, as in the second.

An administrator can stop the review requests by turning off **Server-side Auto mode checks**. Shell commands in **Manual** mode then run unreviewed and, by default, with no approval prompt.